**True or false: five claims about cheaper Claude model setups**

**"Swapping the model is the natural first step in cutting Claude API spend."**
False for a project without an eval. The model sets the intelligence ceiling, so levers that leave the ceiling alone go first, and an unevaluated swap is the riskiest change. A project with an eval that is hillclimbing (testing one change at a time, then keeping or reverting) may try model and effort combinations early, because its eval can detect a stronger model at lower effort being cheaper.

**"If `medium` effort passes the eval, a cheaper tier is next."**
False. Effort trades cost for intelligence, and it is swept on the current model first. A move to a lower tier follows only once `low` passes. The drop is then one tier, and each further notch is checked against the eval.

**"Model selection can run out of moves."**
True. Once no cheaper tier exists, the lever is exhausted, and the right report says so instead of inventing a step.

**"An orchestrator cut cost by about half with no conditions attached."**
False. An orchestrator is a frontier Claude model that plans and delegates bulk work to cheaper workers. In Anthropic's measurements on work larger than any context window, it cost about half as much as the frontier model solo but scored lower. On routine search it acted as tail insurance, at about half the average cost and less still on the expensive tasks. On the harder full set that result reversed.

**"A cheap executor model can decide for itself when to consult its frontier advisor."**
False as a dependable gate. Recognizing a hard case takes the very judgment that the executor lacks. Gating the consultation well requires a cheap signal.